When a user asks Claude about their Google Merchant Center product feed, or about Shopping results such as per-product clicks, impressions and click-through rate (CTR), one skill in the Windsor.ai for Shopping Feeds plugin is intended for the question. It can update Merchant Center products as well as analyze them, working through Windsor.ai. Its name is `google-merchant-center`.